An engineer at a regional bus operator is putting a timetable MCP server on the web, where many clients will send requests. She worries that identifiers from different requests could clash.

For projects already on v1 of the TypeScript SDK, the Node/TypeScript guide in the mcp-builder skill of Anthropic's anthropics/skills repository shows a Streamable HTTP pattern, the transport it recommends for remote servers. An Express app parses JSON, and a `POST /mcp` route creates a new transport for each request. The guide's stated reason is that this is stateless and prevents request ID collisions.

```typescript
import { StreamableHTTPServerTransport } from "@modelcontextprotocol/sdk/server/streamableHttp.js";
import express from "express";

const app = express();
app.use(express.json());

app.post('/mcp', async (req, res) => {
  const transport = new StreamableHTTPServerTransport({
    sessionIdGenerator: undefined,
    enableJsonResponse: true
  });

  res.on('close', () => transport.close());

  await server.connect(transport);
  await transport.handleRequest(req, res, req.body);
});

app.listen(3000);
```

The two options to set are `sessionIdGenerator: undefined` and `enableJsonResponse: true`.